Four outcomes are possible when a caller probes the root of the Claude Tag gateway sample. A 503 means the issuer's key set could not be fetched. A 403 means the token was valid but mapped to no principal, while 401 covers every other token failure. An agent whose token validates and maps to a principal gets `{"ok": true}`. These results come from the validation and mapping logic that all the sample's routes share, applied here by the readiness routes `GET /` and `POST /`.